A property manager named Grace collects inspection photos, PDF reports, and rent spreadsheets by email, then files them by hand. She would like her team to drop them straight into the inspection tracker that Claude built for her.

That tracker is a Claude artifact, and an artifact can include a control for uploading files such as images, PDFs, or spreadsheets saved as CSV. Grace can ask Claude to add one. The artifact's owner and people in her organization who can edit it are the ones able to upload.

Each file can be up to 20 MB, or 2 MB for SVG images, and one artifact can hold up to 5000 files and 1 GB in total. Artifact storage is available on Pro, Max, Ultra, Team, and Enterprise plans, on Claude on the web and Claude Desktop. Storage in legacy artifacts, made in a chat before September 16, 2026, accepts text only.